**A `submitPrompt` wrapper for retrying `$.prompt.submit`**

`submitPrompt($, text)` is a JavaScript wrapper that a Claude Code mod's background job calls in place of `$.prompt.submit`. It saves refused or dropped text in `pendingText`. The `turn.complete` hook clears `pendingText` first, so a second run doesn't submit the same text, and skips `await`, which would hold the hook open until the new turn starts. The variable and wrapper go above `register`, and the hook goes inside it.

```javascript
let pendingText = null

async function submitPrompt($, text) {
  let reason
  try {
    const result = await $.prompt.submit({ text })
    reason = result?.drop ?? ''
  } catch (error) {
    reason = String(error?.message ?? error)
  }
  if (reason.includes('the session was stopped and nobody has sent input since') ||
      reason.includes('was removed from the queue before it ran')) {
    pendingText = text
  }
}

on('turn.complete', async ($, e, next) => {
  if (pendingText !== null) {
    const text = pendingText
    pendingText = null
    submitPrompt($, text)
  }
  return next(e)
})
```